The replay evaluation in Anthropic's On-Call Kit grades Claude's diagnoses of past resolved incidents, but it does not measure whether the humans still cross-examine those diagnoses. Its document, `eval/replay.md`, says that diagnoses being accepted without pushback is a team-culture regression that no replay score will catch. The advice it gives teams is to watch for this in the threads.